`SSL_CERT_FILE` in `.env` points self-hosted Claude Managed Agents on Docker Compose to a certificate file, which lets the server trust your own certificate authority. If `.env` already sets it, add your certificate to that file. Otherwise, save the certificate as `ca.pem` beside `docker-compose.yml`, run `chmod go+r ca.pem`, uncomment the mount to `/etc/cma-server/ca.pem` in `docker-compose.yml`, and add this line to `.env`:

```text
SSL_CERT_FILE=/etc/cma-server/ca.pem
```

In either case, restart the server afterward.